**Why the count is 2 and not 1**

Hannah's test for a Claude Code mod draws a counter pane for the terminal, presses the button once, then does the same for the Desktop app. She expected a saved count of 1 and was puzzled when the check failed with 2.

The result is correct. Several `$.ui.mount` calls within one test use the same loaded module, so the count carries over from the first mount to the second. One press in a `terminal` mount plus one in a `desktop` mount makes two.

```typescript
const PANE = {
  plugin: 'hello-tabs', component: 'Pane', requestId: 'hello-tabs',
  viewport: { columns: 100, rows: 30 },
  props: { title: 'Hello tabs', isFocused: true, bodyColumns: 60,
    placement: 'inline', scroll: { offset: 0, bodyRows: 10 }, view: {} },
} as const

// saved is a Map behind the test's store.get and store.set stubs
for (const surface of ['terminal', 'desktop'] as const) {
  const ui = await $.ui.mount({ ...PANE, surface })
  await ui.press({ key: 'tab-two' })
  await ui.press({ key: 'more' })
  await ui.unmount()
}
expect(saved.get('count')).toBe(2)
```